Claude's computer use tool comes with prompt injection classifiers that run automatically, scanning returned content such as screenshots for planted instructions. They aren't ideal for every use case; a workflow without a human in the loop is one example. To opt out and turn them off, contact support at https://support.claude.com/en/. Precautions such as isolating the environment matter even while the classifiers are on.